Retrieving a spreadsheet that Claude wrote with the code execution tool can be done from a terminal, from PHP code or over raw HTTP, provided the file was created in the Files API. There is no rush, because such a file stays there until its owner deletes it. At a terminal, the CLI command is `ant files download`, and in PHP the call is `$client->files->download()`. Over HTTP, the request is:

```http
GET /v1/files/{file_id}/content
```